**My script runs `claude -p --continue` and it just stopped with a message beginning `This session was started with`. I want it to carry on using the account I'm signed into now. What do I add?**

Add `--allow-account-switch`. The flag is meant for this case: when `claude -p` with `--resume` or `--continue` halts on a `This session was started with` message, it lets Claude Code continue the session on your current sign-in.

```bash
claude -p --continue --allow-account-switch "query"
```

It works the same way when you resume a particular session with `--resume`. The flag requires Claude Code v2.1.341 or later, so check the version on the machine that runs the script.